The multilingual benchmark table from Anthropic reports zero-shot results for four models: Claude Fable 5.2, Claude Opus 5.6, Claude Sonnet 5.6 and Claude Haiku 5.5. Its test is Global-MMLU, which extends the MMLU (Massive Multitask Language Understanding) test set to 42 languages; the table shows English and 14 others. All scores use adaptive thinking at the `max` effort level. Questions that safety classifiers blocked or that went unanswered are excluded, up to 1.7 percent for any score.